**Our team has both Claude Code and Claude Design. Which one should we reach for when?**

Nate Parrott, the Anthropic product designer who built Claude Design, draws the line at production. If you are shipping production software, his advice is to stick with Claude Code, which is for coding. Claude Design covers the other parts of design work. He names three: early ideation, collaboration, and getting buy-in on a direction before anyone commits to building it. The two connect, since a design that is ready to become software can be handed over to Claude Code.